The `Me` object is what the Common Room prospect skill tells Claude to fetch in its Step 0, in order to get the user's segments. When the prospecting targets `Organization` records, meaning accounts already in Common Room, the default is to filter within "My Segments", and that default gives way only if the user asks for a broader search. To learn which filters each object type has, the skill has Claude check `commonroom_get_catalog`.